Two simpler options deserve a test before a team builds a second Claude model into its agent loop for hard decisions. One is running the existing model across its effort settings. The other is pricing the stronger model working alone. Anthropic's coding benchmark gives the reason: its flagship pairing of a cheaper executor with a frontier model ended up about where the executor's own effort curve already sat. Those two results are the benchmark that an advisor has to beat.